**How do I see what our channels would cost without the promo credit?**

*We're trialing Claude Tag in Slack on a promotional credit, and finance wants a sense of what each channel is really consuming. Where's that number?*

Open the Claude Tag analytics page at `claude.ai/analytics/claude-tag` and find the **Spend by channel** table. Its **List price** column gives each channel's spend for the current month at list price, and it includes usage that the promotional credit covered.

The admin usage page at `claude.ai/admin-settings/usage/claude-tag` won't answer this question, because credit-covered usage isn't counted there and displays as $0.00. Keep in mind that the analytics page refreshes once a day, so today's activity will show up tomorrow.